"Captured content is temporarily unavailable" should be treated as persistent once it keeps recurring on the Compliance API local session messages endpoint for an organization that uses a customer-managed encryption key. Stop walking (paging through) that organization's transcripts, and check the key's status in your key management service. The impact is limited to that organization's transcript content. Session metadata stays available everywhere, and transcripts belonging to other linked organizations are unaffected.